A retail chain's admin wants to post a new banner in Claude Desktop and turn on slide artifacts during business hours, without making store managers restart.

He can do this from the chain's bootstrap server, the HTTPS endpoint that sends each user's configuration. Running apps apply a few settings with no restart, including the banner, the display name, the token limit, `relaunchEnforcementHours`, and `configRecheckIntervalMinutes`. Later versions add more:

- Claude Desktop 20.3155.0 or later: the egress allowlist
- Claude Desktop 20.10192.0 or later: a change to `autoModeEnabled`, and turning on `artifactsEnabled`, `artifactsDesignEnabled`, or `artifactsSlidesEnabled`

```json
{ "artifactsSlidesEnabled": true }
```

He adds that key to the existing response. If the same response also changes a setting that needs a restart, such as an inference credential, the feature he turns on waits for that restart. He ships the credential change separately.